**What survives when a memory is deleted**

Deleting a memory from a Claude API memory store (beta) does not remove the record of its changes. Those records, called memory versions, are owned by the store, so they outlive the deleted memory. How long are they kept? At minimum for the version retention period following the moment each one was written, unless the whole memory store is deleted.